A ski-resort booking company retires an AWS KMS key. A developer calls the "disable" operation on Claude Platform on AWS, then is surprised that the key still shows as enabled in AWS KMS.

Claude Platform on AWS keeps customer-managed encryption key (CMEK) registrations: a record of which AWS KMS key ARNs the organization has registered. Five IAM actions read or change that record:

```text
RegisterKey  POST   /v1/organizations/external_keys
ListKeys     GET    /v1/organizations/external_keys
GetKey       GET    /v1/organizations/external_keys/{id}
UpdateKey    POST   /v1/organizations/external_keys/{id}
DisableKey   DELETE /v1/organizations/external_keys/{id}
```

None of them creates, alters, or disables the key inside AWS KMS. `DisableKey` removed the registration and nothing else, so the key itself has to be handled on the KMS side. The five actions are account-scoped and need `Resource: "*"`, and `DisableKey` is rejected while a workspace still uses the key.